While reconciling software licenses, a finance analyst sees Claude seat levels he did not expect. He asks the admin team whether handing out seat levels through company login was ever switched on or off, and gets three different recollections.

The Claude Compliance API keeps the record. The activity type `org_sso_seat_tier_assignment_toggled` means that the organization's single sign-on (SSO) seat tier assignment was toggled, and an admin can list every such activity:

```
GET /v1/compliance/activities?activity_types[]=org_sso_seat_tier_assignment_toggled
```

The boolean `enabled` states whether SSO seat tier assignment is enabled after the change. `previous_enabled` states whether it was enabled before, but it is optional and nullable, so it may be absent or null. Updates to the mappings between identity provider groups and seat tiers are a separate activity type, `org_sso_seat_tier_mappings_updated`.